A consultant who builds security scorecards for dental-lab clients wants a better error message than "not found" when a Claude organization's results won't load.

The call goes to the Compliance API's Security posture results endpoint, which reports how an organization's Claude settings compare with Anthropic's recommended controls. Its 404 has several possible causes, and the message can list them:

- The organization's plan is something other than Claude Enterprise.
- It is a Claude Console organization.
- Its Security posture page in claude.ai is turned off. The 404 lasts until the page is turned on, and a parent organization's key gets it too.

The list isn't exhaustive. Some organizations get 404 with the page still on and all three availability conditions met: Claude Enterprise, Security posture available, and the Compliance API enabled on the parent. The message should therefore avoid claiming that the client misconfigured something.